Running a bundled script and including a bundled file are written differently in a Claude Code plugin command, though both start from the plugin's path. Scripts use inline bash, and files use `@`:

```markdown
!`bash ${CLAUDE_PLUGIN_ROOT}/scripts/script.sh`

@${CLAUDE_PLUGIN_ROOT}/config/settings.json

@${CLAUDE_PLUGIN_ROOT}/templates/report.md
```

A node script works the same way, for example `node ${CLAUDE_PLUGIN_ROOT}/scripts/analyze.js $1` run inline under `allowed-tools: Bash(node:*)`. The command-development skill of the plugin-dev plugin presents these as uses of `${CLAUDE_PLUGIN_ROOT}`, the environment variable that resolves to the plugin's absolute path.